**The `tunnel-token` key and how a rotated value reaches it**

`tunnel-token` is the key inside the `mcp-tunnel-token` Secret that carries the token for a Claude Platform MCP tunnel (research preview) installed by Helm without programmatic access. After rotating in the Console, write the new token to that key and restart the Deployment. Act promptly, since the old token has already stopped working.

```bash
kubectl -n mcp-tunnel create secret generic mcp-tunnel-token \
  --from-literal=tunnel-token='eyJ...' --dry-run=client -o yaml | kubectl apply -f -
kubectl -n mcp-tunnel rollout restart deploy/mcp-tunnel
```